**Q: Could someone show a full connector list for Claude in Office? I've got one MCP server that uses OAuth, one with an API key, and a public one with no login.**

For the Claude Office add-ins (Excel, PowerPoint, Word, Outlook) on a third-party platform, put all three in the `mcp_servers` JSON array:

```json
[
  { "url": "https://mcp.example.com/mcp", "label": "Research" },
  {
    "url": "https://tools.example.com/mcp",
    "label": "Internal tools",
    "headers": { "X-Api-Key": "sk-tools-xxxxx" }
  },
  { "url": "https://docs.example.com/mcp", "label": "Public docs", "discover": false }
]
```

"Research" has no `headers`, so `discover`, the field that controls OAuth sign-in, defaults to `true`. "Internal tools" sends a static header, so `discover` defaults to `false`. "Public docs" needs no authentication and sets `"discover": false` explicitly, since otherwise the add-in would offer a sign-in that the server can't complete.